The founder of a recipe-sharing site is about to let members publish their own photos and write-ups. There is currently no way for someone to report a copied photo and have it removed, and he wonders whether a launch review would notice.

The Eight-Category Launch Review Framework in Anthropic's `product-legal` plugin (anthropics/claude-for-legal) lists this gap among the common findings of its IP (intellectual property) category. The three findings are:

- a copyleft license in a new dependency;
- unclear training data provenance, meaning the origin of the data is uncertain;
- user-generated content without a notice-and-takedown process.

For the third, the framework does not assume one rule. It says to research the applicable safe-harbor regime. The plugin's output is a draft for attorney review rather than a legal conclusion, so a lawyer verifies the finding and decides.